**Loading one MCP tool's full schema on demand**

After a search in a Model Context Protocol (MCP) host turns up a promising tool, the model needs that one tool's input schema, output schema and documentation. Calling `get_tool_details({ name: "salesforce_updateRecord" })` brings back:

```json
{
  "name": "salesforce_updateRecord",
  "description": "Updates a record in Salesforce",
  "inputSchema": {
    "type": "object",
    "properties": {
      "objectType": {
        "type": "string",
        "description": "Salesforce object type"
      },
      "recordId": { "type": "string", "description": "Record ID to update" },
      "data": { "type": "object", "description": "Fields to update" }
    },
    "required": ["objectType", "recordId", "data"]
  }
}
```

No other tool's definition is loaded. This step, which sits between catalog and execute, is the inspect layer of progressive discovery.